While comparing two agents side by side, Olu notices that one names a region for its model calls and the other shows none, and he wonders what decides the location for the second. In Claude Managed Agents, this is the `model.inference_geo` setting, an optional string giving the geographic region for model inference. It appears inside the `model` object of the agent that `POST /v1/agents` returns. That Claude API endpoint is in beta and requires `managed-agents-2026-04-01` in the `anthropic-beta` header.

An unset `inference_geo` is not an error. Requests for that agent fall through to the workspace's `default_inference_geo`. The first agent therefore uses its own value, and the second follows the workspace default, which is the setting Olu needs to check to learn its region.